**Architecture decision record: embedding search for the parts-catalog agent**

*Status:* accepted.

*Context.* Our Claude API agent has hundreds of in-house tools. The built-in tool search tool offers a regex variant and a BM25 variant, and we want retrieval ranked by embedding similarity, which neither variant provides. The agent also uses an MCP server through the MCP connector.

*Decision.* We will write a custom tool search: an ordinary tool of our own, `find_parts_tools`, that runs an embedding lookup and returns `tool_reference` blocks. A `tool_reference` is a pointer to a tool by name, and the API expands the ones we return into full definitions just as it does for built-in search.

*Reply format.* When Claude calls `find_parts_tools`, our handler answers with a standard `tool_result`:

```json
{
  "type": "tool_result",
  "tool_use_id": "toolu_your_tool_id",
  "content": [{ "type": "tool_reference", "tool_name": "lookup_gasket" }]
}
```

We rejected copying the `tool_search_tool_result` shape seen in built-in search responses. That is the server-side format Anthropic's own search uses internally, and client-side implementations always use the standard `tool_result`.

*Consequences.*

1. The embedding index and the request must agree. Any name the index can return needs a matching definition in the request's top-level `tools` parameter, normally with `defer_loading: true`. We will generate both from one catalog file.
2. Deferral for the MCP server's tools is configured in a different place. Those tools don't take `defer_loading` on individual tool definitions. The setting goes on the `mcp_toolset` entry, once in `default_config` for the whole server or tool by tool in `configs`.